Sometimes a GitHub pull request should be left alone by PR Steward, the Claude agent that pushes fixes for review feedback and failing checks, from the moment it opens. An HTML comment placed in the description at opening time does this, and it has to be taken out before PR Steward is started on that pull request later. The marker reads:

```html
<!-- claude-pr-steward-disable -->
```